**Q: My Claude Code marketplace has an npm plugin entry whose package value includes two dots in a row. The validator just says `Invalid input`. I figured `..` only mattered for folder paths?**

It matters for npm entries too. In `marketplace.json`, an `npm` plugin source whose `package` contains `..` fails `claude plugin validate` with `Invalid input` on that entry's `source`, the error for a source object that matches no source type. Remove the `..` from the `package` value and validate again.

Relative-path sources are reported differently. When a relative `source` escapes the marketplace root (the directory that contains `.claude-plugin/`), the error reads `plugins[i].source: Path contains "..": <path>`.